Either of two edits clears `` `tool_result` blocks must come before other content `` when the text or image has its own `user` message right before the late result. One edit moves that content after the results. The other drops it from the request. The Claude Messages API raises this 400 error in that layout because it merges consecutive `user` messages, which leaves the content ahead of the late result. With async tools, a late result is a `tool_result` that follows the running result (`status: "running"`) already sent for the same call.